A gateway connected through Claude Tag's federated agent access answers Claude itself when it refuses Claude's token. The gateway's own response reaches Claude, so the status Claude reports in the thread is the one the gateway returned, usually 401 or 403. This differs from a refused exchange on an AWS role, Google Cloud identity, or authorization server, which Claude reports as HTTP 502 `injection failed`.